**Q: I imported our design system into Claude Design and the results look inconsistent. I thought the import would tidy things up for us.**

Expect the output to mirror the input. A design system import in Claude Design can be no better than the material it comes from, so problems there carry through: a messy codebase or an incomplete file will show up in what Claude produces. This is a known limitation. Take a look at what you imported and check it for disorder or missing pieces. For best results, bring in a complete design system that covers your styles, fonts, and components. When a component exists in your system, you can also name it in your request, such as "Use the Primary Button component."